**How do I turn on Candid for just myself?**

*I'm a freelance grant writer with my own paid Claude subscription, and I've never set up a connector. Everything I've come across mentions admin settings, which I don't seem to have. Where do I click to get the Candid nonprofit data?*

Admin settings are the route for owners of Team and Enterprise organizations. An individual Claude user enables the Candid connector from regular settings:

1. Open **Settings > Connectors**.
2. Choose **Browse connectors**.
3. Search for **Candid** and select it.
4. Follow the instructions shown to enable it.

After that, Claude can search Candid's nonprofits, foundations, and knowledge resources for you. The connector is in beta and is available on all paid Claude plans.